### Showing "tokens used" under a streamed answer

*Hello! I have a little Ruby chat app that streams answers from the Claude API, and I'd love a footer saying how many tokens the answer took. The pieces I print are only text, though. Where does that number live, and when can I read it?*

It lives on the accumulated message, the final message that the Anthropic Ruby SDK's stream object hands you. Read `stream.accumulated_message.usage.output_tokens` for the final output token count. The value is available once the stream has ended, and `accumulated_message` waits for that point itself.

```ruby
# stream comes from client.messages.stream
stream.text.each { |text| print(text) }
puts "\nOutput tokens: #{stream.accumulated_message.usage.output_tokens}"
```

Print the text before reading the count, since `stream.text` yields nothing after the stream is consumed.